A graduate student in analytic number theory has a tidy general theorem about a family of functions, and it came out suspiciously easily. He wants one quick test that would tell him whether something is wrong. The math-olympiad skill, from the plugin of the same name in Anthropic's anthropics/claude-plugins-official repository, offers the question "Does this prove RH?", where RH is the Riemann Hypothesis. The test is to specialize the theorem to the zeta function ζ. If that specialization is a famous open problem, the skill says the proof has a gap. It calls this its most reliable red flag. The skill's adversarial verifier runs a broader version as pattern #4, asking whether a theorem specializes to a famous object, such as ζ or quadratic reciprocity, and proves something open about it.